An instructional designer wants a study tool that makes students pull knowledge from memory and then tells them what was weak. Anthropic's case study on Syracuse University describes one built by Jeff Rubin, the university's Chief Digital Officer, for his own course after a multiple-choice version did little. The redesigned practice assessment works like a flash card. A student receives a term and types in an answer. Claude grades the response and identifies where it could be stronger, based on actual words Rubin has used in class. Exam scores jumped 12 points, the highest first-exam results in his 15+ years of teaching the course. Rubin credited the design of the exercise: "It wasn't the tool. It was how I was using it."